**Which cloud platforms let Claude Code use skills from MCP servers? Any minimum version?**

Five cloud providers support MCP skills in Claude Code:

- Amazon Bedrock
- Claude Platform on AWS
- Google Cloud's Agent Platform
- Claude Models on Google Cloud (Anthropic managed)
- Microsoft Foundry

Developers need Claude Code v2.1.347 or later, plus a supported model and session type. The supported models are a Fable model, or Claude Opus 4.8, Sonnet 5, Haiku 5.5, or later. Sessions run with `claude -p`, GitHub Actions, or the Agent SDK don't support MCP skills. On all five providers the skills are off until an administrator sets `disableDirectMcpSkills` to `false` in managed settings.